Every `GET` under `/v1/compliance/review` on Claude Platform on AWS is checked against an AWS IAM action that begins with `Reveal`, not `Get` or `List`. CloudTrail files these reads under Management (control-plane) events. For cases, whether the list (`/cases`) or one case (`/cases/{id}`), the action is `RevealAccountComplianceReviewCases`. Notices (`/notices`) need `RevealAccountComplianceReviewNotices`, and a single item (`/items/{id}`) needs `RevealAccountComplianceReviewItem`. Each name sits in the `aws-external-anthropic` namespace.